Calls to Claude Fable 5.1 that failed because a Workspace had retention off will succeed once 30-day retention is on for that Workspace in the Claude Console, provided the organization already has access to the model. The same holds for other Covered Models, which all require 30-day retention. A zero data retention organization on the Claude API makes these calls with the Workspace's existing API keys and needs no new ones.